An online furniture store's support bot lets one model open each ticket and passes follow-ups to Claude Sonnet 5.5. The developer must decide between Claude Opus 5.5 and Claude Haiku 5.5 for the opening turn, and wants the first model's reasoning to survive the handoff.

Survival depends on whether Claude Sonnet 5.5 can read the `thinking` blocks in the replayed history. It reads blocks from Claude Sonnet 5, Claude Opus 4.8, Claude Haiku 4.5 and earlier models, and from Claude Haiku 5.5, on every platform offering both models. It cannot read those from Claude Opus 5, Claude Opus 5.5, or any Claude Fable or Claude Mythos model.

Claude Haiku 5.5 therefore meets the goal. Opening on an Opus 5-series, Fable or Mythos model means the follow-up returns 200 with those blocks dropped, reported as `model_binding_mismatch` when the beta header is on.